A wealth management team lead once opened a generated deck and found pale text that was barely readable against its background, although nothing in the file's underlying markup had looked wrong. He wonders how Claude is meant to catch such problems in a competitor deck.

The competitive-analysis skill, found in the Market Researcher plugin of Anthropic's financial-services repository, closes its quality checklist with an instruction for this case. Claude is told to run standard visual verification checks on every slide. The skill gives the reason: these checks catch overlaps, overflow and low-contrast text that don't show up when reading back the XML, the markup behind the slides. The instruction applies in both environments the skill supports, the PowerPoint add-in where the deck is open live and chat where Claude generates a `.pptx` file.